Two approvals can lead to different outcomes in the same Claude agent. A user who confirms "yes, delete that branch" clears Claude to act, while a user who confirms "yes, send the transfer" does not clear Claude to move the money. The first case follows Anthropic's sample prompt for balancing autonomy and safety, which asks for confirmation before risky actions. The second follows the full "Payments, account numbers, and financial records" block, whose ban on Claude sending payments takes precedence over that sample wherever payments are involved.